**Schema notes: storing the history of Managed Agents workflow runs**

Our database records workflow runs from Claude Managed Agents (beta). A run executes a workflow, a program the agent writes to run many agents in session threads. We checked the schema against a review of 300 contracts for a change-of-control clause.

**`events` table.** It has three identifier columns, kept separate. In the sample events, the event's `id` starts with `sevt_`, `workflow_run_id` starts with `wrun_`, and phase IDs start with `wrph_`. Every sample event has `processed_at`, for example `"2026-10-09T14:01:45Z"`.

**`runs` table.** The run's end and the agent's answer get separate columns because they are separate moments. In the contract review, `workflow_run.created` is followed by `workflow_run.status_running`, then phase events and `session.thread_created` events. `workflow_run.status_ended` delivers `result: {"type": "completed"}`. Only afterward does the agent say "41 of the 300 contracts have one," and `session.status_idle` arrives with `end_turn`.

**`threads` table.** A thread's end time may be earlier than its run's. The server can archive a thread once it returns its result or the run finishes with it. We also avoid reading `terminated` as proof that a result was returned: a thread still running or waiting on our client when it is archived is stopped by the server first.

**`messages` table.** Rows belong to a thread, because each thread has its own conversation history.

**Files and credentials.** Neither hangs off a thread. All of a run's threads work in the session's sandbox on the same files, including those of a memory store the session mounts. An inline agent (one the workflow defines) uses its MCP servers with the credentials the session resolves for them.